**Web fetch with dynamic filtering (Claude API input lever)**

The web fetch tool on the Claude API offers dynamic filtering, which keeps boilerplate from fetched pages out of the model's context. Since everything that enters context is input the developer pays for, dropping that material lowers input tokens. It belongs to the group of input-token levers that send the model only what a task needs. As with the others, its effect on cost per completed task should be checked against the project's eval.